**The `input_schema` of `get_quote`, property by property**

`input_schema` declares the arguments that Claude supplies when it calls a client-side tool. For `get_quote` in Anthropic's customer support agent guide, it has `"type": "object"` and five properties, each carrying a description. `make` and `model` are strings, while `year`, `mileage` and `driver_age` are integers. All five appear in `required`.

```python
"input_schema": {
    "type": "object",
    "properties": {
        "make": {"type": "string", "description": "The make of the vehicle."},
        "model": {"type": "string", "description": "The model of the vehicle."},
        "year": {
            "type": "integer",
            "description": "The year the vehicle was manufactured.",
        },
        "mileage": {
            "type": "integer",
            "description": "The mileage on the vehicle.",
        },
        "driver_age": {
            "type": "integer",
            "description": "The age of the primary driver.",
        },
    },
    "required": ["make", "model", "year", "mileage", "driver_age"],
},
```